**`claude -p` with `--plugin-dir`: mod problem output**

`claude -p` runs Claude Code non-interactively. When such a run also uses `--plugin-dir` and keeps the default text output format, Claude Code prints its one-line report about a mod problem to stderr. A code error that stops the mod from loading and a skipped hook are examples. One case is handled differently: if another mod refuses yours, that line is written to the debug log and not to stderr.